**Productivity plugin: an optional step for the morning briefing**

Installing the Productivity plugin is optional for a daily briefing in Claude Cowork. The plugin supplies the `/start` and `/update` skills as a starting point, but the plain-language morning briefing prompt, which asks what's on fire, what's due, who's waiting and which three things to do first, works without it. If an admin manages plugins and Productivity isn't available yet, the user can skip that setup step.